**Q: One of my team members asked for a higher usage credit cap. How do I say yes from a script?**

Use the approve endpoint of the Claude Enterprise Admin API, which is in public beta for Enterprise organizations with usage credits enabled:

```
POST /v1/organizations/spend_limit_increase_requests/{spend_limit_increase_request_id}/approve
```

A spend limit caps a member's usage credit spending over a recurring period. Approving a pending increase request does two things: it writes a per-user spend limit for the requester and moves the request to `approved`. The member's request carries no requested figure, so you choose the new limit and send it as `amount` in the body. Authenticate with an Admin API key that has the `write:spend_limits` scope, passed in the `x-api-key` header.